**Indirect prompt injection in Claude tool use**

Indirect prompt injection is an attack in which instructions meant to redirect Claude are embedded in text that reaches it through a tool's output. On the Claude API it can happen with any tool, async or not. Tool output can carry text from sources that the developer doesn't control, such as a ticket, an email, a build log, or a fetched page, and an attacker who can influence one of those sources might hide instructions there.